The Zoom Clips collaborator and comment endpoints have four granular OAuth scopes in `granular-scopes.md`, the Zoom plugin's reference in Anthropic's knowledge-work-plugins repository:

- `clips:read:list_collaborator` gets the collaborators of a clip.
- `clips:delete:collaborators` removes a collaborator from a clip.
- `clips:read:list_comments` lists clip comments.
- `clips:delete:comment` deletes a comment.

An `:admin` variant is listed for each one, for example `clips:delete:collaborators:admin`. The read scope spells "collaborator" in the singular and the delete scope uses the plural.